An indie studio builds its game server in Rust and wants Claude to write dialogue for shopkeepers. Before designing prompts, the developer needs proof that one request goes out and text comes back.

The Rust SDK for the Claude API (the `anthropic` crate, in beta) does this through the Messages API, which gives direct access to Claude models. This program greets Claude Opus 5.6:

```rust
use anthropic::{
    Client,
    types::messages::{MessageCreateParams, MessageParam, Model},
};

#[tokio::main]
async fn main() -> anthropic::Result<()> {
    let client = Client::from_env()?;
    let params = MessageCreateParams::builder()
        .model(Model::ClaudeOpus5_6)
        .max_tokens(1024)
        .messages([MessageParam::user("Hello, Claude")])
        .build();
    let message = client.messages().create(params).await?;
    println!("{}", message.text());
    Ok(())
}
```

`Client::from_env()` creates the client, and the builder collects the model, the token limit and the user message. The call to `client.messages().create(params)` is awaited, and `message.text()` supplies the reply for printing. Swapping the greeting for a shopkeeper prompt is the next step.